Closing issues and deleting branches in the wrong repository is the risk facing anyone who forks anthropics/riv2025-long-horizon-coding-agent-demo and runs `make reset` without changing one variable. The reset target takes its repository from `GITHUB_REPO`, whose `?=` default in the Makefile still names the original deployment's repo. Two remedies appear in the archived project's LEARNINGS.md. One drops the default so that every deployer must supply a value. The other derives the value from this command:

```bash
gh repo view --json nameWithOwner -q .nameWithOwner
```